On her train commute, Elena, a high school teacher, liked asking Claude by phone to update lesson plans stored on her home computer. The feature she used for that has been retired, and she wants somewhere to carry on.

That feature was Dispatch, a limited beta in Claude Cowork. One place to continue is the new version of Claude projects, which is in beta and rolling out gradually. If Elena has it, she can start a project and message Claude from her phone. Claude can work with files on her computer while the computer is awake and connected.

To use her lesson plans, she connects a folder on her computer, then asks Claude to run a thread there. Projects don't match Dispatch feature for feature.